`name()`, `id()` and `evaluatedPermission()` are three accessors on the object that `event.asAgentToolUse()` returns in a Claude Managed Agents stream read with the Anthropic Java SDK's beta API. `name()` shows which tool the agent runs. `id()` is the value a tool confirmation refers to. `evaluatedPermission()` reveals whether the call is paused, which is the case when it equals an `Optional` of `ASK`.

```java
if (event.isAgentToolUse()) {
    var call = event.asAgentToolUse();
    System.out.println("\n[Using tool: " + call.name() + "]");
    boolean paused = call.evaluatedPermission()
        .equals(Optional.of(BetaManagedAgentsAgentEvaluatedPermission.ASK));
    if (paused) System.out.println("Needs confirmation: " + call.id());
}
```